The founder of a small tutoring business tells a freelancer that Zoom is broken in their Windows app. Looking closer, the freelancer cannot yet tell whether the app runs meetings inside itself or merely hands users a link fetched from Zoom's web API.

That question is the first check in the Meeting SDK Windows preflight runbook of the Zoom plugin, a partner-built Claude plugin in Anthropic's knowledge-work-plugins repository. Under "Confirm Integration Surface," it says to confirm that the project is a Meeting SDK embed path for Windows, not REST `join_url` only. An embed path means the app uses the Meeting SDK itself. The remaining checks, covering SDK initialization, authentication and event handlers, concern that embed path, so the freelancer settles which approach the app uses before going further.